**Encryption keys on the Data retention page: adding a customer's key**

**Encryption keys**, on the Claude Console's Data retention page, is where a platform adds a key that an Enterprise Frontier Safeguards (EFS) customer holds. Follow **Add key**, and in the dialog box select **Use this key exclusively for one of your customers**. The checkbox may not appear. In that case, don't finish in the Console: close the dialog box and use the Admin API to add the key. Confirm that the key's cloud account, project or tenant is the customer's before either route.